**First day trying message threads. I added `"type": "continue"` but kept my system prompt and tools in the request like always, and got a 400 with no code to look up. What did I do wrong?**

A continue request must leave out `system` and `tools`, because the thread keeps the values from its create request. Including either one produces a 400 that has no `error_code`. The same code-less 400 appears when a continue request lacks `previous_message_id`. Those are two examples, and other requests with `thread` can fail this way too.

Message threads are a Claude API beta (header `message-threads-2026-08-12`). A valid continue turn sends only the new messages plus this parameter:

```json
"thread": {"type": "continue", "previous_message_id": "<previous id>"}
```